**Mirroring transcripts to a store and resuming from it (Python Agent SDK)**

Python developers who wanted session transcripts mirrored into a store, with sessions resumable from that store, gained both abilities in Claude Agent SDK for Python 0.1.64. Mirroring ran via `--session-mirror`. The storage side was defined by five methods, namely `append`, `load`, `list_sessions`, `delete` and `list_subkeys`, and an in-memory reference implementation called `InMemorySessionStore` came with the release. The protocol that groups those five methods is named `SessionStore`, and its addition brought the Python SDK level with the TypeScript SDK for this feature.